Deep codebase awareness, as described in Anthropic's Code Modernization Playbook, is an agentic coding tool's automatic understanding of a project's structures, dependencies and architectural patterns. The playbook says effective tools understand and navigate complex codebases without requiring extensive manual setup. They should use this awareness to run multi-file tasks, which enables consistent changes across an entire codebase.